Noor is a freelance translator who has a tax registration number for her business. She is about to subscribe to Claude and wonders whether the number can go on the account from the start, or whether she has to sort it out separately.

The Claude signup flow can handle this. A person signing up for a Pro, Max, or Ultra subscription may have the option to enter a Tax or VAT ID, meaning a tax identification number or a value-added tax number. Whether the option is offered depends on location, so not every subscriber sees it.

Noor should enter her address information during signup. If that address is eligible for tax purposes, an optional Tax or VAT ID field appears, and she can type her number there. When the ID is entered correctly, she can continue with the subscription signup.